Starting from zero AI use and opting in only as analysis supports it is one way for a creator to decide about AI. Under this approach, AI is not assumed at the outset. The creator first examines their practice with a set of analytical tools, then determines whether to bring AI in and how. This is the central stance of the Claude Academy course "AI Fluency for Creative Work," which introduces the tools used for that examination.